# Which Request Archives a Memory Store: Claude API, AWS or Google Cloud

A memory store is a container for agent memories in the Claude API. The beta archive operation is irreversible on each platform below, and the host and the authentication differ. The endpoint lists three optional headers: `anthropic-version` (string), `anthropic-beta` (array of AnthropicBeta) and `anthropic-workspace-id` (string).

**Calling the Claude API directly:** use `api.anthropic.com` with an API key as the bearer token and an empty body.

```bash
curl https://api.anthropic.com/v1/memory_stores/$MEMORY_STORE_ID/archive \
    -X POST \
    -H 'Content-Length: 0' \
    -H 'anthropic-version: 2026-10-21' \
    -H 'anthropic-beta: agent-memory-2026-07-22' \
    -H "Authorization: Bearer $ANTHROPIC_API_KEY"
```

**Using Claude Platform on AWS:** use the regional host, sign with SigV4, and name the workspace in a header.

```bash
curl https://aws-external-anthropic.$AWS_REGION.api.aws/v1/memory_stores/$MEMORY_STORE_ID/archive \
    -X POST \
    -H 'anthropic-version: 2026-10-21' \
    -H 'anthropic-beta: agent-memory-2026-07-22' \
    --aws-sigv4 "aws:amz:$AWS_REGION:aws-external-anthropic" \
    --user "$AWS_ACCESS_KEY_ID:$AWS_SECRET_ACCESS_KEY" \
    -H "x-amz-security-token: $AWS_SESSION_TOKEN" \
    -H "anthropic-workspace-id: $ANTHROPIC_AWS_WORKSPACE_ID"
```

**Using Google Cloud (Anthropic managed):** place the project and the workspace in the URL, and authenticate with a gcloud access token.

```bash
curl https://claude.googleapis.com/v1/projects/$ANTHROPIC_GOOGLE_CLOUD_PROJECT/locations/global/workspaces/$ANTHROPIC_GOOGLE_CLOUD_WORKSPACE_ID/invoke/v1/memory_stores/$MEMORY_STORE_ID/archive \
    -X POST \
    -H 'Content-Length: 0' \
    -H 'anthropic-version: 2026-10-21' \
    -H 'anthropic-beta: agent-memory-2026-07-22' \
    -H "Authorization: Bearer $(gcloud auth application-default print-access-token)"
```

| Platform | Credential | Where the workspace appears |
|---|---|---|
| Claude API | API key | Not named in this request |
| Claude Platform on AWS | AWS keys and session token | `anthropic-workspace-id` header |
| Google Cloud (Anthropic managed) | gcloud access token | URL path |

All three commands end in the same path, `/v1/memory_stores/$MEMORY_STORE_ID/archive`. Of the three optional headers, only `anthropic-workspace-id` varies among them, and it appears solely in the AWS command.